**Automatic compaction in Claude Code**

Automatic compaction is the step Claude Code takes by itself when a conversation gets close to the auto-compact window, the fill level of the context window at which the automatic pass runs. The pass swaps the conversation history for a structured summary, exactly as the manual `/compact` command does. Because of it, a long conversation does not bring the session to an end: work continues from the summary, and most startup content, such as the project-root CLAUDE.md and auto memory, is reloaded from disk.